Wedding seating charts involve many small moves and a few big decisions. A developer building an event-planning agent puts Claude Sonnet 5.6, the best combination of speed and intelligence, on the small moves, and has three candidates for guiding it: Claude Opus 4.8, Sonnet 5.5 and Opus 5.

Only the last one works with the Claude API's advisor tool (beta, header `advisor-tool-2026-03-01`), where the executor model consults an advisor model mid-generation. A Sonnet 5.6 executor accepts ten advisors: Mythos and Fable at versions 5.2, 5.1 and 5, Opus 5.6, Opus 5.5, Opus 5, and Sonnet 5.6 itself (`claude-sonnet-5-6`). Opus 4.8, Opus 4.7 and Sonnet 5.5 are not accepted, and an invalid pair returns a `400 invalid_request_error`.

The Messages API request sets its top-level `model` to `claude-sonnet-5-6` and passes this Python tool list:

```python
tools = [
    {
        "type": "advisor_20260301",
        "name": "advisor",
        "model": "claude-opus-5",
    }
]
```